**Q: New to the Claude API. When I fetch my organization's RBAC groups, do I have to say which API version I want, and where would that go?**

The version goes in a request header named `anthropic-version`, and on the List RBAC Groups endpoint (`GET /v1/organizations/rbac_groups`) that header is optional. Its value is a string. Anthropic's example call for the endpoint includes it and sends `2026-10-21`:

```bash
curl https://api.anthropic.com/v1/organizations/rbac_groups \
    -H 'anthropic-version: 2026-10-21' \
    -H "Authorization: Bearer $ANTHROPIC_API_KEY"
```

Note that it is a header and not one of the query parameters, which are `limit` and `page`. Before you try the call, check that you're in a Claude Enterprise organization, because the RBAC (role-based access control) Groups API is limited to those.